**A surge of spans after submitting batch work**

A sudden rise in trace volume following a big batch job on the Claude API has a likely cause: since the December 10, 2026 release notes, requests in a Message Batch emit spans as they are processed, and with Full content those spans carry prompts and replies. The decision to skip them is made per batch, at creation, by sending a `traceparent` header whose sampled flag is off. The spans in question are named `anthropic.messages.create`.